A computer science student working on a group project has installed an add-on that links Claude Code to her group's issue tracker, and she assumes that she now has a set of commands to memorize. The add-on is the Linear plugin, and its instructions are simpler than that: ask Claude in natural language to interact with the Linear workspace. The plugin's listing in the Claude plugin marketplace suggests prompts to try. To record a defect, she can write "create a Linear issue for this bug". To see her own share of the work, she can ask "what are my assigned Linear issues?". When she suspects that a login problem has already been reported, "search Linear for authentication issues" is the example to follow.